**A hire fell through after they'd already accepted. If I delete their invite, are they out of our Claude Enterprise org?**

No, that call returns 400. Withdrawal through the Admin API applies only to invites whose status is `pending`. For an `accepted` invite the person has joined, so remove them as a member instead. An `expired` invite can't be withdrawn either and also returns 400.

While an invite is still `pending`, `DELETE /v1/organizations/invites/{invite_id}` withdraws it and deactivates the link in the invitation email. It requires the `write:members` scope. In the Anthropic Python SDK:

```python
client = anthropic.Anthropic()

deleted_invite = client.organization.invites.delete("invite_01QrStUvWxYzAbCdEfGhIj")
print(deleted_invite.id)
```